**Q: Webhook events and app type for RTMS on ordinary Zoom meetings?**

For meetings, Zoom Realtime Media Streams (RTMS) uses two webhook events: `meeting.rtms_started` and `meeting.rtms_stopped`. The payload identifies the meeting by `meeting_uuid`, and the app type is a General App. These values come from the supported-products table in the `zoom-rtms` skill of the partner-built Zoom plugin for Claude. Since RTMS processing is event-triggered, your backend waits for `meeting.rtms_started` before it begins handling the stream. The skill's prerequisites add that the General App needs the RTMS feature enabled.